**Question: We handle refusals fine for regular Claude API calls and are now switching to streaming. Does anything new need handling?**

Yes, streaming refusals. A refusal is a response in which a safety classifier, a check that runs on responses as well as requests, declined the request. It can end the response partway through. In a non-streaming call you can check `stop_reason` before showing anything. In a stream, the refusal can arrive after text is already on the user's screen.

Your interface therefore needs a way to take back what it displayed. Discard the partial output, then show the `stop_details` explanation or a message of your own. The HTTP status is still 200, so error handlers and automatic retries won't catch it.